School administrators click "generate timetable," wait, and sometimes receive an empty result. The logs show the full output allowance used up with no answer written. The app calls Claude Sonnet 5.6 with `output_config.effort` set to `max`.

Thinking counts toward `max_tokens`, so Claude Sonnet 5.6 can reach the limit before it begins its answer, especially at `max` effort. There are two remedies. Lowering the effort level reduces how much the model thinks. Raising `max_tokens` gives it more room, up to 128,000 tokens. The field is `maxTokens` in the Java and PHP SDKs and `MaxTokens` in C# and Go. With a large limit, the response should be streamed. Request fields for the second remedy:

```json
{
  "model": "claude-sonnet-5-6",
  "max_tokens": 128000,
  "output_config": {"effort": "max"}
}
```